PreToolUse is a Claude Code hook event, and Anthropic's December 11, 2025 hooks article calls it the most commonly used hook. It fires after Claude chooses a tool but before that tool executes. The script attached to it can inspect the planned action and then approve it, block it, request user confirmation or modify the parameters. A matcher filters which tools trigger it, as `"Write"` does here:

```json
{
  "hooks": {
    "PreToolUse": [
      {
        "matcher": "Write",
        "hooks": [
          {
            "type": "command",
            "command": "/path/to/validate-file-path.sh"
          }
        ]
      }
    ]
  }
}
```